Six lawyers in one department each built their own way of prompting Claude for contract reviews. When the general counsel changed a standard last month, she emailed everyone and hoped they would all update their notes. Two didn't.

On Claude Team and Enterprise plans, one person can set up a Project and share it, so colleagues get the same setup. Everyone then reviews against identical standards, and nobody has to configure a personal approach.

Sharing also fixes the update problem. When standards change, the general counsel updates the Project's knowledge base once, and the change propagates to all users of that Project. The standards guide and custom instructions become a single shared configuration for the department rather than six separate versions.